**How to call the advisor tool across several turns (Claude API, Python SDK)**

The advisor tool is a beta server-side tool in the Claude API. It lets the model named in the request, called the executor, consult a second model, called the advisor. Because the tool is in beta, requests go through the beta namespace and carry the flag `advisor-tool-2026-03-01`. Raw HTTP clients send the header `anthropic-beta: advisor-tool-2026-03-01` instead.

1. Send the first request with `client.beta.messages.create(...)` and the beta flag.
2. Append everything in `response.content` to `messages` as the assistant turn. The advisor's output arrives in `advisor_tool_result` blocks, and these go back along with the other blocks.
3. Add the next user message and call again.

In this snippet, `tools` is a list that already holds your advisor tool definition, and `request_options` holds the remaining request parameters, such as the executor `model`.

```python
response = client.beta.messages.create(
    betas=["advisor-tool-2026-03-01"],
    tools=tools,
    messages=messages,
    **request_options,
)
messages.append({"role": "assistant", "content": response.content})
```

Two rules govern the follow-up requests. First, an advisor call can still be pending when a response ends, either after `pause_turn` or when `tool_use` appears in the same turn. A request sent in that state without the advisor in `tools` gets a 400, so keep the tool declared.

Second, treat the advisor definition as fixed for the life of the conversation. Dropping the tool, or editing its `model` or `caching`, invalidates the thinking blocks that the history already holds. Choose `caching` once at the start, and wait for a new conversation before swapping or removing the advisor.